A user who wants a report as a desktop PDF and a mobile PDF can create it and download the files without logging in, according to the Claude marketplace listing for the plugin that does this work. Login becomes necessary when that user wants to register uploads. The plugin is FeatPaper, and the documents and reports it makes are registered on FeatPaper.